**`defaultMode: 0755` on a mounted hook volume**

`defaultMode: 0755` is the volume setting to use when a Kubernetes ConfigMap or Secret contains hook scripts for a Claude Code self-hosted runner. It applies to a volume mounted read-only on Linux at the runner's host config directory (`~/.claude` by default), or at or below a Claude Code folder there such as `hooks/`.

```yaml
defaultMode: 0755
```

Seeding from such a volume requires Claude Code v2.1.339 or later, and self-hosted environments, which run cloud sessions on your own infrastructure, are in public beta on Team and Enterprise plans.